**Mature Versus High-Growth Companies in Task 3 Valuation: A Comparison**

The initiating-coverage skill, part of the equity-research plugin in anthropics/financial-services, treats mature and high-growth companies differently in two places in its Task 3 valuation workflow. One is the multiple used for comparable companies ("comps"). The other is the expected range for the weighted average cost of capital (WACC), the discount rate in a discounted cash flow model.

| | Mature | High-growth |
|---|---|---|
| Appropriate comps multiple | EV/EBITDA | EV/Revenue |
| WACC reasonableness range | 7-10% (mature/stable) | 10-14% (tech/high-growth) |

EV is enterprise value, and EBITDA is earnings before interest, taxes, depreciation and amortization. For typical companies, the WACC check uses a range of 8-14%.

The remaining comparables checks draw no such distinction. They call for 5-10 comparable companies and a documented reason for choosing each peer. A statistical summary showing the maximum, 75th percentile, median, 25th percentile and minimum is marked mandatory. Data must be properly sourced with dates noted, and any premium or discount must be justified with specific factors.

Two of the skill's sanity checks then test the result against outside reference points. The historical multiple check compares the company with its own past: it asks whether the implied multiple is in line with the company's historical trading range and requires an explanation if it is not. The peer comparison looks across the peer group and asks whether fundamentals justify the premium or discount, naming growth, margins and market position as the things to check.